**Guides for C#, Ruby and Rust developers in Claude Code**

A C# developer working with Managed Agents, or a Ruby or Rust developer working with batches and files, got dedicated guides in Claude Code on December 18, 2026. Version 2.1.353 delivered them along with code that fits the current Anthropic SDKs and uses the helpers built into those SDKs. All of this arrived in the `/claude-api` skill.